The customer-escalation skill in Anthropic's customer-support plugin (anthropics/knowledge-work-plugins repository) advises quantifying business impact where possible along six dimensions. Breadth asks how many customers or users are affected and whether that is growing. Depth asks whether they are blocked or inconvenienced. Duration covers how long the issue has gone on and how long until it is critical. Revenue covers ARR (annual recurring revenue) at risk and pending deals affected. Reputation asks whether the issue could become public or involves a reference customer. Contractual asks about SLA (service level agreement) breaches and contractual obligations.